**An always-allow Inference hooks handler ignores the payload, so in Python can I skip reading it and just write the verdict?**

Read it anyway. The starter server for Inference hooks (Claude Enterprise only) drains the body, since transcripts can be megabytes, and sets HTTP/1.1 so the connection stays open between verdicts:

```python
from http.server import BaseHTTPRequestHandler, ThreadingHTTPServer


class VerdictHandler(BaseHTTPRequestHandler):
    protocol_version = "HTTP/1.1"

    def do_POST(self):
        self.rfile.read(int(self.headers.get("Content-Length", 0)))
        verdict = b'{"action": "allow"}'
        self.send_response(200)
        self.send_header("Content-Type", "application/json")
        self.send_header("Content-Length", str(len(verdict)))
        self.end_headers()
        self.wfile.write(verdict)


ThreadingHTTPServer(("", 8000), VerdictHandler).serve_forever()
```

This listens on port 8000, so expose it at a public `https://` URL, for example behind a TLS-terminating reverse proxy on a host you control. Reverse-tunnel services are not supported. It verifies no signatures, so add that before enforcing.